**Can Claude Opus 5.5 take a 2560x1440 screenshot unscaled?**

Just barely. Claude Opus 4.7 and later models, which include every model supporting `computer_toolset_20260801`, accept up to 2,576 pixels on the long edge and 4,784 visual tokens. Visual tokens are counted as `⌈width / 28⌉ × ⌈height / 28⌉`:

```python
import math

math.ceil(2560 / 28) * math.ceil(1440 / 28)  # 92 * 52 = 4784
```

That Python check lands exactly on the cap. The cap works out to approximately 3.75 megapixels, but size against the token count, not a pixel total.

Fitting doesn't make it a good display choice. Resolutions above 1920x1080 should be avoided for performance reasons, and requests with more than 20 images apply a stricter width and height limit.